SEP-1686, the Model Context Protocol (MCP) Tasks proposal created on 2025-10-20, said it fully supported the deep research use case with one exception. It supported polling a tool call's state deterministically, so that the result could be retrieved immediately and then deleted from the server. The exception was telling the model that a result is ready, which the proposal regarded as a concern of the host application. It is now a historical record of the experimental tasks feature in the `2025-11-25` specification.